**Which comes first when linking a cloud account to Anthropic: setting up access in the cloud, or verifying in the portal?**

Granting access comes before verifying, and identifying the account comes before both. Linking an AWS account, Google Cloud project, or Azure subscription in Anthropic's Verification Portal follows this order:

1. Identify the account that you want to link.
2. Grant verification access.
3. Verify that access.

Your cloud can need a minute to apply the setup, so if the last step says “Couldn’t verify access”, wait that long and click **Try again**. Until verification succeeds, the attempt is stored only in your browser, and other admins see the account as not linked.